Writing an integration against the raw Claude API means setting the authentication, `anthropic-version` and `content-type` headers by hand. A developer can have those headers managed automatically, and also get type-safe request and response handling, streaming support, built-in retry logic and error handling, request timeouts and connection management. All of these come with the official client SDKs from Anthropic.